**The regulatory-legal config file and its flags**

The configuration of the regulatory-legal plugin in Anthropic's claude-for-legal repository is a plain-text file that users can read and edit directly, stored at `~/.claude/plugins/config/claude-for-legal/regulatory-legal/CLAUDE.md`. The setup skill can also revise it:

```
/regulatory-legal:cold-start-interview --redo
/regulatory-legal:cold-start-interview --redo <section>
/regulatory-legal:cold-start-interview --check-integrations
```

The first form runs a full re-interview, the second re-interviews a single part, and the third re-checks what is connected.